`ant beta:worker` is one of the two forms that a worker takes in self-hosted Claude Managed Agents, and an SDK worker is the other. A worker runs an agent's shell and file tools, but it doesn't isolate the `bash` tool. That tool is a real shell, with the same permissions and network access as the worker process. If you launch a worker yourself, place it in a disposable container or VM that holds nothing you need to protect.